**Q: Smallest workflow step so Claude Code Action answers @claude mentions?**

Reference the action and pass your API key, nothing else:

```yaml
- uses: anthropics/claude-code-action@v1
  with:
    anthropic_api_key: ${{ secrets.ANTHROPIC_API_KEY }}
    # No prompt needed - responds to @claude mentions
```

The only input under `with:` is `anthropic_api_key`. Leaving out `prompt` is deliberate: without it, Claude Code Action runs in tag mode (Interactive Mode), the mode that responds to `@claude` mentions. Adding a `prompt` would switch the step to agent mode (Automation Mode). This example comes from the action's experimental features documentation, which cautions that experimental features may change or be removed at any time and are not supported for production use.